A single `require "anthropic"` line is the import a Ruby program uses to message Claude Opus 5.5 on Amazon Bedrock's `bedrock-mantle` endpoint. The program fixes the region at `us-east-1`, caps the answer at 1024 tokens through `max_tokens`, and guards its `puts` with `if text_block`. The object that holds the region and exposes `messages.create` is an instance of `Anthropic::BedrockMantleClient`.

```ruby
require "anthropic"

client = Anthropic::BedrockMantleClient.new(aws_region: "us-east-1")
message = client.messages.create(
  model: "anthropic.claude-opus-5-5",
  max_tokens: 1024,
  messages: [{role: "user", content: "Write a haiku about rain."}]
)

text_block = message.content.grep(Anthropic::Models::TextBlock).first
puts text_block.text if text_block
```